Calling `ToParam()` on a response in the Anthropic Go SDK turns a `Message` into a `MessageParam` in one step. The SDK uses two types for conversation turns: `Message` is what `client.Messages.New` returns, and `MessageParam` is what the `Messages` field of a request holds. A manual tool use loop, where your own code runs the tools and calls the Claude API again, uses the method to record the assistant turn, and it does so before processing any tool calls.

```go
messages = append(messages, resp.ToParam())
```